Anthropic's Small Business plugin for Claude never requires connectors, the links between Claude and a business's tools. With no tools connected, every skill still works from a CSV export, a pasted email, an uploaded PDF or plain conversation. The README sums up the role of connected tools in one line: "Connectors make it deeper, never mandatory."